A vague `description` is one that gives Claude too little detail to determine when an Agent Skill should be selected. The three lines below are examples to avoid in the `SKILL.md` frontmatter. None of them names a specific operation or a trigger. A better description says what the Skill does, includes key terms, and states when to use it.

```yaml
description: Helps with documents
```

```yaml
description: Processes data
```

```yaml
description: Does stuff with files
```